**Video modes and SharedArrayBuffer in Zoom's web SDKs**

The Zoom plugin for Claude is a partner-built plugin in the anthropics/knowledge-work-plugins repository. Its HD video resolution guide describes two video modes in Zoom's web SDK v2 and later. WebRTC is the primary mode, and the guide credits it with enhanced performance, adaptive bitrate and better congestion control. WebAssembly is the fallback. It uses a custom Zoom codec, gives more reliable 720p and supports virtual backgrounds. SDK v2 picks between the two automatically, going by network and device conditions.

A separate factor in HD quality is SharedArrayBuffer (SAB), a browser feature that the guide lists as required for sending 720p video. SAB needs cross-origin isolation headers on the server: `Cross-Origin-Opener-Policy: same-origin` and `Cross-Origin-Embedder-Policy: require-corp`. The guide's test for SAB has two steps:

```javascript
function checkSABSupport() {
  if (typeof SharedArrayBuffer === 'undefined') {
    console.warn('SharedArrayBuffer not available - HD features limited');
    return false;
  }
  
  // Check if cross-origin isolated
  if (!crossOriginIsolated) {
    console.warn('Not cross-origin isolated - SAB may not work');
    return false;
  }
  
  return true;
}
```

The first condition asks whether `SharedArrayBuffer` exists at all, and HD features are limited when it does not. The second asks whether `crossOriginIsolated` is true, since SAB may not work otherwise. The function returns `true` only when both pass.

Safari has its own entry in the guide's troubleshooting table. When HD video does not work there, the stated cause is that SAB is not supported, and the remedy is to check that the Safari version is 15.2 or later.